A 10 percent pricing premium is the cost of pinning Claude in Amazon Bedrock traffic to one AWS region of your choosing. That premium, measured against global pricing, belongs to the regional endpoint type, which exists to serve data-residency requirements. If maximum availability matters most and no extra charge is wanted, requests can be routed dynamically over every available region, which is what the global endpoint type does.